**The `p` key in `/workflows`**

Pressing `p` on a run opened in Claude Code's `/workflows` view resumes it, whether the dynamic workflow was paused, stopped, or failed. The key isn't always offered: check the footer of the progress view, and if `p` is missing, ask Claude to relaunch the workflow using the same script. One precondition applies, which is that Claude Code won't resume a run while its agents have yet to exit.